A small studio keeps its Claude Code add-ons checked into the repository, and the lead developer wants them to work when a teammate runs a session in the cloud instead of on a laptop. One of their hooks calls a script that sits in a parent directory.

Since Claude Code 2.1.335, cloud sessions can load the plugins and mods kept in a repository's `.claude/skills` folder, so the checked-in add-ons are picked up there.

The parent-directory script is the risk. A hook that reaches out of its plugin's folder with `../` fails in a cloud session, and that failure can block shell commands. Before relying on cloud sessions, the lead should search the plugins' hooks for `../` paths that leave the plugin's folder, since those are the ones that break.